The deepest and most frequent reasoning Claude offers under adaptive thinking comes from effort `max`. One step down, long exploration is served by `xhigh`, which thinks more readily and deeply than `high`. For thinking on most requests that benefit, with depth on complex ones, the level is `high`. Moderate thinking that can be skipped on routine questions is `medium`, and minimal thinking, dropped where speed matters most, is `low`. Whichever of these Claude Platform effort levels a developer picks, a response can still arrive without a thinking block.